**My instinct with new platform features is to click through the setup and fix mistakes later. Any reason not to do that with Enterprise Frontier Safeguards?**

Yes: some of the choices can't be reversed, so Enterprise Frontier Safeguards (EFS, in beta on Claude Platform) calls for a plan before you start in the Claude Console. Attaching a customer-managed key, for example, is permanent.

Settle these points first:

- Which workspaces will use EFS.
- How protected health information (PHI) stays out of it.
- Which steps you can undo, and what else each step changes.
- Where the storage bucket will live, and what your cloud provider will bill for it.
- Who on your team is involved: a cloud admin, an Organization Admin and reviewers for Safety Cases.